An aquarium's staff app keeps tank-care notes in a spreadsheet with three columns: link, heading and body. The developer wants to hand each matching row to Claude so that answers about water changes point back to the right note.

On the Claude Messages API, each row becomes a `search_result` content block, a wrapper for one piece of retrieved content. Four fields are required: `type`, which must be `"search_result"`; `source`, a string such as a URL; `title`, a descriptive string; and `content`, an array of text blocks. The body text goes inside that array, never directly as a string.

```json
{
  "type": "search_result",
  "source": "https://notes.example.com/reef-tank",
  "title": "Reef Tank Water Changes",
  "content": [
    { "type": "text", "text": "Change part of the reef tank water every Monday." }
  ],
  "citations": { "enabled": true }
}
```

The `citations` object is optional, but citations stay off unless it enables them.